The operator's own credential in Anthropic's openshell-policy quickstart creates Claude Managed Agents agents and sessions. The dispatcher never holds it, because `start.sh` drops it. The reviewer service needs it only in `claude` mode or to send interrupts, and the `stop` and `resume` commands need it to send interrupts as well. The other two credentials inherited from the `../openshell` demo stay in their places: the environment key remains on the sandbox host, and each sandbox's workload holds only its own session's token.